# Briefing: the BigQuery reference in claude-tag-plugins

Anthropic's claude-tag-plugins repository on GitHub holds plugins for @claude that connect the agent to common SaaS services. Each service has its own plugin, so a workspace can connect exactly the services it uses. The bigquery plugin includes a skill named bigquery-api, and that skill's reference file, `api.md`, documents the endpoints of the BigQuery REST API.

**Base address.** Every endpoint is rooted at `https://bigquery.googleapis.com/bigquery/v2`. Most are scoped to a project and begin with `/projects/{project}/...`. Below, `{p}` stands for the project.

**Headers.** The first header goes on every request, and the second on any request with a body:

```
Authorization: Bearer ${BQ_TOKEN}
Content-Type: application/json
```

The runtime injects the bearer value, so a placeholder is fine there.

**Synchronous queries.** `jobs.query`, at `POST /projects/{p}/queries`, runs a query synchronously. Its body fields are `query`, `useLegacySql` (shown as `false`), `timeoutMs`, `maxResults`, `dryRun`, `parameterMode`, `queryParameters`, `defaultDataset` and `labels`. Results are fetched or paged with `jobs.getQueryResults`, at `GET /projects/{p}/queries/{jobId}`, whose parameters are `location`, `maxResults`, `pageToken`, `startIndex` and `timeoutMs`.

**Asynchronous jobs.** `jobs.insert`, at `POST /projects/{p}/jobs`, submits a job asynchronously. Its body has two parts:

```
{"configuration":{...},"jobReference":{"projectId","jobId","location"}}
```

The `configuration` object describes the work, and `jobReference` identifies the job by project, job ID and location. When the caller supplies a `jobId`, the insert is idempotent.